**Timeline of a Westlaw Deep Research run in Claude**

Westlaw Deep Research is a legal research capability provided by Thomson Reuters. It reaches Claude through the `cocounsel-legal:deep-research` skill, part of the CoCounsel Legal plugin in the anthropics/claude-for-legal repository on GitHub. The skill lays out a sequence of stages for Claude to follow.

**Before the run.** The user needs a CoCounsel Legal subscription, and the MCP connector must be enabled for that user's account.

**At the start.** Claude calls `legal_research_start_deep_research(query, jurisdictions)`, which returns a `conversation_id`, the identifier that later calls use. The skill then has Claude tell the user that deep research is underway and briefly restate the legal question in natural, professional language. The `conversation_id` is not shown to the user.

**While the research runs.** Claude checks progress repeatedly with this call:

```
legal_research_check_deep_research_status(conversation_id)
```

Polling continues until the response's `is_terminal` value is true. A Bash `sleep` must always run between one poll and the next, and the skill forbids calling the status check back-to-back without sleeping.

**When the status is "complete".** Claude retrieves the finished report:

```
legal_research_get_deep_research_report(conversation_id)
```

The report itself is the `answer_text` field of the response. The skill describes it as the final output of the research lifecycle, and no further tool calls are required once it has been fetched.